**Worked example: from overlapping records to one reminder**

This hypothetical run shows how the rules of invoice-chase, a skill in Anthropic's small-business plugin, direct Claude when an owner uses QuickBooks, Stripe and Airwallex.

*Step 1: screen the QuickBooks list.* Accounts receivable contains one customer whose email domain is the owner's own and another with "Demo" in its name. Some setups hold internal billing accounts or test records, so before drafting Claude filters out the first and flags the second. Names containing "Test" or "Internal" are flagged the same way.

*Step 2: compare with Stripe.* A remaining customer is overdue in both QuickBooks and Stripe, which may be the same invoice recorded twice. Claude tries invoice number first and falls back to amount plus due date. If the match stays uncertain, it flags the case to the owner and sends one reminder, not two.

*Step 3: match Airwallex.* The customer also has two Airwallex invoices. Airwallex numbers invoices itself, in the `INV-XXXX-0002` style, and those numbers match nothing in the ledger. The first invoice stores the ledger invoice number in `metadata`, which Claude matches on first. The second has no `metadata`, as often happens with subscription-generated invoices, so Claude resolves `billing_customer_id` with `retrieve_billing_customer` and matches on customer plus amount plus due date.

*Step 4: draft once.* Every overdue invoice for this customer is consolidated into a single email that gives a total amount and lists the invoice numbers. The skill forbids a second reminder in the same batch because it looks disorganized and may trigger a spam filter. The numbers listed are ledger numbers, never Airwallex's own, because the customer's copy carries the ledger number.